Priya maintains an open-source parsing library, and contributors keep asking her whether their changes make it faster or slower. She wants to find a performance tool that she can use with Claude, and she wants to know who builds it before she installs anything.

One candidate is CodSpeed, a plugin listed in the Claude marketplace at claude.com/marketplace/plugins/codspeed. The listing names CodSpeed as the maker, so the plugin and its developer share a name. It describes CodSpeed as "the all-in-one performance testing toolkit." That phrase is the listing's own description of the product. The listing ties it to benchmarking results, flamegraphs and performance comparisons, which is the kind of information her contributors are asking about. To check the details herself, Priya can open that marketplace page, where the "Made by" line reads CodSpeed.